**My structured JSON from Claude Opus 5.6 runs to about 2,000 tokens with thinking counted, so I set `max_tokens` to 2,000. Also, I only fail fast on errors. Anything wrong?**

Both choices need a change. With structured outputs or strict tool use, a Claude Opus 5.6 response can consume more output tokens than it returns to you. Give `max_tokens` roughly double the output that you expect, thinking included, which means about 4,000 in your case. The parameter is `maxTokens` in Java and PHP and `MaxTokens` in C# and Go.

Failing fast will also lose requests that could succeed. The API can return 429 and 529 errors when it compiles a JSON output schema, so retry on those two status codes.